Fatima has inherited the Terraform files of a nonprofit's education platform. While documenting them, she asks where the organization's Anthropic Workspace stores its data and whether she could edit that location later.

The answer is in `workspace_geo`, a String nested under `data_residency` in the `anthropic_workspace` resource of the Anthropic Terraform provider. It names the geographic region for workspace data storage. The only available value is "us", which is also the default when the field is omitted. Written out explicitly, it looks like this:

```terraform
data_residency = {
  workspace_geo = "us"
}
```

The region is immutable after creation. It can only be set when the resource is created, and a Terraform plan that changes it fails. Fatima can therefore record in her notes that the storage region is "us" and is fixed for the existing workspace.